Retention of local session transcripts in the Compliance API takes one of three values. The default is 6 years. A Claude Enterprise organization that has set a finite custom conversation retention period gets that period. Organizations with HIPAA readiness enabled get 30 days. Local sessions are the ones that run on users' machines, such as Claude Code in the terminal or Cowork in Claude Desktop.